**We ran Claude Desktop in a third-party deployment for a while before configuring an organization ID. Can those older sessions be brought over without every user doing it by hand?**

They can, with a beta option added in Claude Desktop v1.44121.1 (2026-09-02): the boolean subfield `claudeAiImport.automatic3pImport`. It defaults to `false` and is independent of `claudeAiImport`'s `enabled` subfield. Two conditions must hold: the subfield is `true`, and `deploymentOrganizationUuid` is set. The app then copies that computer's earlier third-party sessions, those stored before an organization ID was configured, into that organization's session store. The copy runs in the background, once per device.

```json
{
  "claudeAiImport": {
    "automatic3pImport": true
  }
}
```